**How does the email-agent demo pull action template files into the running process? Static imports listed somewhere?**

There is no static list. In the Actions Specification (v2) of the email-agent demo in anthropics/claude-agent-sdk-demos, the private TypeScript method `ActionsManager.loadTemplate()` imports each action template (a `.ts` file exporting a `config` and a `handler`) dynamically at runtime. It joins the file name to the actions directory and appends a query string holding the current timestamp:

```typescript
const filePath = join(this.actionsDir, filename);
const module = await import(`${filePath}?t=${Date.now()}`);
```

The `t` value comes from `Date.now()`, evaluated when the file is loaded. `loadAllTemplates()` calls this method once for each eligible file in `agent/custom_scripts/actions`.